# Why hasn't the outcome evaluation started? A diagnostic walk for Managed Agents async tools

In a Claude Managed Agents session created with async tools, an outcome evaluation doesn't begin just because the agent looks finished. It waits until no script is open, or until a stop ends the turn. Scripts are what the agent starts to make tool calls while it keeps working. Work through these questions.

**Did the outcome get defined?** A `user.define_outcome` sent while the session is at `requires_action` returns a 400. A `user.message` is accepted in that state, with an optional `system.message` after it in the same request, but except after some stops it doesn't answer or cancel the open call. Pairing the message with a `user.interrupt` in one request at `requires_action` gets a 400, as does a message at the session's budget.

**Did the agent stop early?** Read `session.error` events, and inspect each idle, including one with `requires_action`. In Python:

```python
if event.type == "session.error":
    print(event.error.message)
elif event.type == "session.status_idle":
    if event.stop_details and event.stop_details.type == "refusal":
        print("The agent refused")
```

An idle is the only event that reports a refusal, and it might never be sent. A session that stays `running` in silence can need a `user.message` or a `user.interrupt` from you.

**Is a background process involved?** In a cloud environment, a process that a `bash` call leaves behind, such as a test server, doesn't keep the session `running`, so it doesn't explain that status. It can survive an interrupt, and it can stop once the sandbox has had no calls for a few minutes, so it may or may not still be up.